**Four misconceptions about Claude Tag Bundle plugins**

A Claude Tag Bundle loads plugins into Claude's Slack sessions. You manage its plugin list with the Claude Tag API, which is in beta and restricted to Claude Enterprise organizations.

**"Calling `update` appends to the list."** It replaces the list. In the Python SDK, giving a Bundle a second plugin means sending both IDs:

```python
client = anthropic.Anthropic()

result = client.beta.organization.claude_tag.bundles.plugins.update(
    "capp_011CZkZjLP1cWxj5EtMmdgbq",
    plugin_ids=["plugin_01Hq3vX8kZcN2mB7pR4tY9wL", "plugin_01Mr2wP7sU3aJ8vX5cY6nS9t"],
)
```

Afterward, `result.plugin_ids` holds the new list. Build the request from a fresh read, since any plugin left out is removed.

**"Adding a plugin is only a configuration change."** An added plugin runs code. Its hooks and MCP servers execute in the sessions that use the Bundle, and the update itself can end a running session in a channel and start a new one.

**"Setting a plugin to `not_available` turns it off in Slack."** A plugin in a Bundle can keep loading with that installation setting, and also when the settings limit it to a group of members.

**"Clearing it from my Bundles through the API finishes the job."** First drop it from the lists your pipeline sends, or it can be added back. Then list the Bundles, read their plugins, and remove it from each one that holds it, using claude.ai wherever the API refuses. Reading Bundles can miss attachments to all of Slack, to a workspace, or to a channel where an admin or member added the plugin, so remove those in claude.ai. A session that's already running might keep the plugin anyway.